After a long run of two hundred cases against her Claude-based language-tutoring app, a developer tries to total the tokens and finds the usage column full of zeros. Her earlier trial had printed a plausible score, so she had never opened the output.

The claude-api skill's build-eval workflow guards against this with a pilot: run the eval once on the full set if it is cheap, or on a handful of inputs otherwise. Before computing anything, read the row that the runner wrote to `results.jsonl`. `model`, `usage`, the trace file and any chosen guardrail fields should all be present and non-trivial.

A field that is missing or zero in the pilot will be missing or zero on all N cases, and it usually can't be reconstructed after the full run. This time she runs three cases and fixes the runner until one row is complete.